**A customer we marked for zero data retention just churned. Can we hand their user profile to the next company that signs up?**

Don't reuse it. On Claude Platform, a zero data retention (ZDR) eligibility mark covers only the end customer you actually checked, so that user profile must never serve anyone else. The new company needs its own eligibility check and, if you mark it, its own profile.

For each marked end customer, send that customer's profile ID on every request you make for them. If you later want to see whether a profile holds the mark, retrieve the user profile with the `platform-efs-attestation-2026-11-05` beta header, the same one used to set the mark. The mark is the `efs_edc_20261119` key in `policy_attestations`.